Halfway through linking a design tool to claude.ai, a podcast producer's login window stalls, and trying again gets her nowhere. Her browser has several extensions installed.

For QuickDesign's connector, the quickdesign skill's MCP reference suggests two remedies when the connect flow fails partway. The first is to try once in an Incognito or private window, because browser extensions sometimes block third-party cookies. The second is to clear claude.ai's connector entry and add it again, since a stale token left by a half-finished setup can stick around. To re-add it, she opens her profile, goes to Settings and Connectors, clicks "Add custom connector", pastes `https://app.quickdesign.io/api/mcp`, keeps the default OAuth setting and clicks Add. The consent popup at `my.quickdesign.io/mcp/authorize` then gives her a fresh chance to log in and click Allow.